**Building an entity tracker from nothing**

A new compliance tracker needs a list of legal entities to start from. In Anthropic's claude-for-legal corporate-legal plugin, that list is the entity table under `## Entity Management` in the plugin's `CLAUDE.md` practice profile, which an org chart upload during the cold-start setup can fill in. A populated table is used as is; an empty one means the user is asked to run the cold-start module or supply the entities. This is the opening step of the entity-compliance skill's Mode 1 (Initialise), triggered by a missing tracker or by `--rebuild`.